**Plugin conflicts in RPG Maker MZ. Does RPG Maker Helper check for them?**

Yes, through its `/plugin-audit` command. RPG Maker Helper by oasis-b is a Claude marketplace plugin for RPG Maker MV and MZ projects, and `/plugin-audit` looks at the RPG Maker plugins used in the game. It does two things: it checks plugin order and conflicts, and it sums up what each plugin does. RPG Maker Helper is read only, so the audit reports on the plugin setup and any reordering is left to the developer.